An observability engineer wants a dashboard that separates the moments when Claude only looked at an Office file from the moments when it changed one. His first attempt guessed from tool names.

Office agents already classify each call on the `agent.tool_execution` span, which is sent once per tool call to a custom OpenTelemetry collector (available to Claude Enterprise organizations and to Amazon Bedrock, Google Vertex AI or gateway deployments). He can filter on these attributes:

- `tool.read_write`: `read`, `write` or `read_write`
- `tool.owner`: `first_party`, `mcp` or `server`
- `tool.caller`: `server` or `client`

Two further attributes identify the call. `tool_name` holds the tool identifier, such as `get_cell_ranges`, `execute_office_js` or `edit_slide_xml`, and `tool.id` is a unique ID for that one invocation. Grouping by `tool.read_write` gives him the split directly, and `tool.id` tells apart repeated calls to the same tool.